While building a smart-greenhouse controller, a developer notices that some of the agent's requests to change the irrigation schedule arrive already marked as refused. He worries that an unanswered request will leave the agent waiting, so he drafts a handler that replies "not permitted" to each one.

That handler isn't needed in Claude Managed Agents. A request to run one of your own functions arrives as an `agent.custom_tool_use` event. When its `evaluated_permission` is `deny`, the server answers the call itself. The client does not run the tool and does not send a `user.custom_tool_result`. In a Python event loop (permission policies on custom tools need `anthropic` 2.19.0 or later), the case has no branch at all:

```python
match event.evaluated_permission:
    case "allow":
        ...  # run the tool, send its result
    case "ask":
        ...  # confirm, then run if approved
# On deny, do nothing: the server answers the call itself.
```